**Isn't an organization-wide key the safer pick so everything works?**

*I've set up plenty of APIs, and my habit is to choose the broadest scope so nothing blocks me. For "Building with the Claude API" on Claude Academy, should I just scope my key to the whole organization?*

For this course, the broader option works against you. An Anthropic API key for the whole organization needs an extra header on its requests, and the course doesn't send that header. Set Scope to Default workspace in the Claude Console's Create key dialog.

If the Scope field doesn't appear for you, that can be normal: the dialog's fields vary with your organization and your role.